A fund administrator knows that something in a client's token holdings does not add up and needs a short list of the worst offenders. The Inventory Reconciliation tab of the TRES Finance Ledger Reconciliation report identifies them. Any asset whose Check (T) or Check ($) value is non-zero has an inventory discrepancy, and a non-zero value in either column is enough to count. The playbook of `tres-report-analyzer`, a skill in the TRES Finance plugin for Claude Code, tells Claude to count those assets, report how many pass versus fail, and name the top 3 failing assets by absolute check amount, so a large negative gap ranks alongside a large positive one. The Cost Basis Roll Forward report has an Inventory Reconciliation tab with the same structure, where Claude is told to count pass and fail by asset.